Checking how full a Claude Code session's context window is depends on which layout the Claude Desktop Code tab shows. Users of the earlier layout click the usage ring beside the model picker and read the popover. Users of the current layout click the context meter beneath the prompt box for a breakdown by category, unless the session details panel beside the chat includes a **Context** card, in which case that card is the place to look. Regardless of layout, entering `/context` in the prompt box writes the category breakdown into the chat.